**Claude Fable 5.2 stopped and asked whether to proceed with a database step. What's the best reply?**

Spell out the action you are authorizing. A bare "continue", a "go", or a thumbs-up leaves unsaid what you want done, and the better practice with Claude Fable 5.2 is to state exactly that. For a database step, the reply could be:

```text
Yes, run the migration on the staging database
```

That message names both the operation and its target. Use the same habit whenever you ask Claude Fable 5.2 to keep going: write the specific next step in place of a generic go-ahead.